A connection gets through if any single Kubernetes network policy admits it. That rule matters when you enable the egress gateway, the sandbox proxy of self-hosted Claude Managed Agents, because the server chart then adds a policy opening API port 8400 to all sources, which cancels a restriction you wrote yourself. You can retain the restriction, provided your policies allow your clients or load balancer, the dispatcher and sandboxes in `cma`, and the pods in `cma-server` labeled `anthropic.com/role: environment`. To do so, add `egressGateway.ownAPIPortPolicy: true` to `cma-server-values.yaml`.